Message threads change what a follow-up request to the Claude Messages API has to contain. Normally the API is stateless and each request repeats the full history. With this beta feature, the API can keep the conversation, and later requests send only the new messages. The feature doesn't replace an application's own storage. A thread is best-effort and short-lived, so the application continues to keep the whole conversation on its side.